**Q: The link I was given for the Claude Sonnet 3.5 system card is a long string of hex characters ending in .pdf. That looks off. Is it the real one?**

It is, provided it matches this address exactly:

https://www-cdn.anthropic.com/c7822cdc35ad788ec87e14b3a9d45010f1f86c38.pdf

The Model cards page of the Claude Platform documentation points to that PDF as the Claude Haiku 3.5 and Sonnet 3.5 System Card. A system card is the detailed documentation for Claude models, and this file describes two of them jointly: Claude Sonnet 3.5 and Claude Haiku 3.5. Because the file name contains no model name, you can't work it out from a pattern, so save the link itself.